**Why a changed file does not break the cached prefix**

Once Claude has read a file in Claude Code, a copy of its contents sits in the conversation, and later changes you make to the file leave that copy as it was. Prompt caching compares the beginning of each request with what was processed before and finds no difference there. For this reason, editing files in your repository counts among the actions that keep the cache.